Every time an escalation arrives, Devon, a support agent at an online furniture retailer, repeats the same chores. He searches old tickets for the same complaint, works out whether the warehouse or billing team should take it, and types an opening reply to the customer.

Claude Tag covers those three steps when it triages an escalations channel. It matches the escalation to earlier tickets, tags the team that owns it, and drafts a first response for an agent to send. This requires a connected ticketing tool and triage assigned to Claude as a standing responsibility, an ongoing job given once in the channel. Proactive replies must be on for Claude to act without being tagged.

Devon's part shifts to checking. He opens the ticket Claude matched, reads the draft, and sends it himself from the support tool, because Claude does not send customer replies.